**Q: I learn best from working code. Was there a sample implementation of MCP's URL mode elicitation, and in what language?**

Model Context Protocol proposal SEP-1036 (created 2025-07-22, status Final) lists a reference implementation in TypeScript that covers both client and server. It is the `feat/url-elicitation` branch of ArcadeAI's `mcp-typescript-sdk`, linked as a comparison against `main` of the modelcontextprotocol/typescript-sdk repository:

```
https://github.com/modelcontextprotocol/typescript-sdk/compare/main...ArcadeAI:mcp-typescript-sdk:feat/url-elicitation
```

URL mode elicitation is the mode in which a server directs the user to a URL in the browser for interactions that bypass the MCP client. SEP-1036 doesn't reflect protocol changes made after finalization, so compare what you learn from the branch with the current MCP specification.